An HR systems developer wants new hires to become reachable by name in Zoom Phone and leavers to drop off the list, driven by the company's onboarding script. The Zoom Phone API manages this list under its Dial by Name Directory tag, using one path with three methods.

```
GET    /phone/dial_by_name_directory/extensions   ListUsersFromDirectory
POST   /phone/dial_by_name_directory/extensions   AddUsersToDirectory
DELETE /phone/dial_by_name_directory/extensions   DeleteUsersFromDirectory
```

The script adds users with POST, removes them with DELETE, and lists the users in the directory with GET. The path ends in `extensions` even though the operation IDs speak of users, and it carries no user ID segment, including for DELETE. The partner-built Zoom plugin in Anthropic's knowledge-work-plugins repository records these endpoints in `skills/rest-api/references/phone.md`, which mirrors the official Zoom API Hub OpenAPI document for Phone.